A rolling activity log is what Anthropic recommends that customers keep for Claude Platform on AWS, the Anthropic-operated service accessed through an AWS account. The log should cover at least the most recent 30 days, and a longer window also fits the recommendation. It serves two purposes: understanding your usage patterns and investigating issues when they come up.